At a game studio, one shared key for the self-hosted Claude Managed Agents server has been pasted into many scripts. Everyone now signs in through the studio's identity provider, and the infrastructure lead wants the shared key to stop working everywhere.

The setting for this is `auth.refuse_server_api_key`. When it is `true`, the server rejects the server API key on every route. Its default is `false`, and it can be set only in the YAML settings file, because it has no environment variable.

```yaml
auth:
  refuse_server_api_key: true
  issuers:
    - name: studio
      issuer_url: https://id.example.com
      audiences: [studio-agents]
      roles:
        - group: infra
          role: admin
```

Two conditions matter before the switch. The value `true` needs at least one entry in `auth.issuers`, the list of OpenID Connect issuers that the server accepts tokens from. Also, every admin CLI command that takes the key fails afterward, so the lead should check which scripts run such commands.